`cowork_enabled`, returned by the Compliance API endpoint `GET /v1/compliance/organizations/{organization_id}/settings`, reports whether members can use Cowork as a separate product. Its admin setting is "Enable for your organization", for Cowork. Unified Chat and Cowork has its own Boolean, `chat_cowork_unified_enabled`. A third Boolean, `efficient_mode_enabled`, reports whether efficient mode is on for unified Chat and Cowork.